The two-person maker of an email-drafting add-on meters every customer's Claude usage in a spreadsheet and invoices it monthly. One client, a large ticketing company, would prefer that the cost land on its own Claude account. The maker also has Priority Tier capacity that it wants its requests to draw on.

Linked billing, a Messages API feature, replaces the spreadsheet: customers pay for the Claude usage in the product through their own Claude organization.

The capacity question is handled by service tiers, a Claude Platform feature that lets a request use your organization's Priority Tier capacity. The two are easy to keep apart. Linked billing concerns who pays for usage in the add-on, and service tiers concern which capacity a request uses.